Some calculations in a workbook may be driven by VBA macros and so cannot be audited by reading cell formulas alone. If the model under review uses macros, Claude is to point out any calculations of that kind. The direction to do so appears in the notes of audit-xls, a spreadsheet-auditing skill that Anthropic keeps in anthropics/financial-services under the earnings-reviewer agent plugin.